`block.thinking` holds the text of a thinking block in a Claude API response, and it is empty by default on Fable 5/5.1/5.2, Mythos 5/5.1/5.2, Opus 4.7+ and Sonnet 5+. On those models the thinking display defaults to omitted. Opting in with `"display": "summarized"` fills the field with summarized thinking text, as in this Python SDK call:

```python
response = client.messages.create(
    model="claude-opus-5-6",
    max_tokens=16000,
    thinking={"type": "adaptive", "display": "summarized"},
    messages=[{"role": "user", "content": "Is 391 prime?"}],
)
```